**Q: I'm pretty new to all this. We keep our own list of memory stores, and I'd love to hear about it when one gets added or taken away. Which webhook events should I look for?**

Look for three event types in the Claude API's beta webhooks: `memory_store.created`, `memory_store.archived` and `memory_store.deleted`. Each webhook payload is a `BetaWebhookEvent` object, and the event type sits in its `data.type` field.

The data for each of these events has four more fields: `memory_store_id`, `organization_id`, `workspace_id` and `id`. To match an event with an entry in your list, use `memory_store_id`, which is the ID of the memory store that triggered the event. The `id` field inside `data` is deprecated, and the resource-named field `memory_store_id` is the one to use in its place.